A union steward has been asked to draft ground rules before his local adopts any automated assistant, and he wants an example that members themselves approved. The National Domestic Workers Alliance (NDWA) has one: its national assembly ratified core principles for what became Ask Aya, its AI support tool built on Claude. Alistair Stephenson, NDWA's Chief Strategy and Impact Officer, summarized them in Anthropic's case study. "One principle was simply: AI must enhance and not degrade the quality of work," he said. "Human-centered care must be at the heart of everything." The principles also set three requirements for the tool. It had to protect worker privacy, stay opt-in, and remain worker-governed. The steward can see that these rules cover both the effect on work and who controls the product.